After reading that Anthropic had stopped taking applications to its founder program, the CEO of a language-tutoring startup got worried. Her company was accepted earlier, and she wonders whether the benefits are winding down too.

They are not. Claude Startups, Anthropic's program for early-stage founders building on Claude, is continuing for current members even though its cohort is full and new applications are not being accepted. Her membership includes three things. The first is offers on AI-native tools through the Claude Startup Stack, a set of offers from companies building on Claude. The second is access to group sessions with Anthropic's Applied AI team, held every other week. The third is invites to Claude Startup events, hackathons, and community meetups.